**The cap on tool results saved to disk in Claude Code**

The saved tool result cap in Claude Code limits a tool result written to disk to 1 GB. It was added in version 2.1.265, released on September 8, 2026. The conversation shows a preview of a saved result, and that preview states when the saved file was truncated, so the cut is not silent.